**Meeting SDK, Video SDK and Zoom Apps SDK Compared**

Three Zoom software development kits (SDKs) appear in the decision framework of choose-zoom-approach, an architecture-selection skill in the partner-built Zoom plugin for Claude, published in Anthropic's knowledge-work-plugins repository. The skill assigns each SDK a different kind of problem.

| What the developer is building | Primary surface |
|---|---|
| Zoom meetings embedded in the developer's own app | Meeting SDK |
| A fully custom video experience | Video SDK |
| Something that runs inside the Zoom client | Zoom Apps SDK |

The Meeting SDK and the Zoom Apps SDK point in opposite directions. The former brings Zoom meetings into another app, while the latter is for building within Zoom's own client.

The boundary between the Meeting SDK and the Video SDK is protected by two explicit guardrails, one for each possible mistake:

- "Do not recommend Video SDK when the user actually needs Zoom meeting semantics."
- "Do not recommend Meeting SDK when the user needs a fully custom session product."

Under these rules, the deciding question is whether the product needs Zoom meeting semantics or a fully custom session. A need for meeting semantics rules out the Video SDK, and a need for a fully custom session product rules out the Meeting SDK.

The Meeting SDK shows up in one more row of the framework, this time as a conditional addition. When the problem is real-time media extraction or a meeting bot, the skill's recommendation is the RTMS surface, and the Meeting SDK joins it only when needed.